A solo developer behind an interior-design planner has only ever used standard Claude API features. Clients revise room layouts over hundreds of messages, and she wants older discussion boiled down automatically. She is puzzled that this needs something extra on the request.

The extra piece is a beta header. Beta headers give access to experimental features and new model capabilities before they become part of the standard API. What she wants is threshold compaction, where the API writes a summary of older context once a conversation reaches a token threshold. It is still in beta, so it sits behind such a header, and the required value is `compact-2026-01-12`.

On her Messages API requests she sends that header and adds a `compact_20260112` edit in `context_management.edits`. Compaction then begins at 150,000 input tokens by default.